**Managing Spotify's feature flags and experiments from Claude Code**

A developer who runs feature flags, experiments and A/B tests on Spotify Confidence can manage them from the editor while working in Claude Code. Migration tools for bringing flags over from other platforms are available in the same place. All of this comes from one entry in the Claude plugin marketplace, a plugin that carries the platform's own name, Confidence.